**Stopping a runaway build from freezing the session**

Sergei compiles a large C++ codebase on a Linux workstation. Every so often Claude Code starts a build that eats all available memory, and the session stalls until he kills the process from a second terminal. He has been keeping a system monitor open just to catch it.

Claude Code 2.1.233 (August 14, 2026) added memory cgroup support for Bash tool commands on Linux, so that a runaway build can't stall the session. A cgroup is the Linux mechanism for limiting the resources of a group of processes, and the Bash tool is how Claude runs shell commands.

The support is opt-in: Sergei enables it by setting `CLAUDE_CODE_TOOL_MEMORY_LIMIT` before he starts Claude Code. It was added for Linux, so it suits his workstation, and it covers Bash tool commands such as his builds.